A lab technician tries to fetch an instrument manual attached to a Confluence page with curl. The server answers with a redirect, and the PDF never arrives.

The Confluence reference in the confluence-api skill of Anthropic's claude-tag-plugins repository explains why. The raw bytes of an attachment come from the v1 endpoint `GET /rest/api/content/{id}/child/attachment/{attId}/download`, which returns a 302 redirect. curl follows it only when given `-L`:

```
curl -L -u email:api_token \
  "${CONFLUENCE_BASE}/rest/api/content/{id}/child/attachment/{attId}/download"
```

`${CONFLUENCE_BASE}` is the site's `/wiki` root, such as `https://your-domain.atlassian.net/wiki`, and `-u` handles the Basic authorization with her email and API token. She may also come across links of the form `/download/attachments/...` in attachment metadata. The reference says those ad-hoc URLs are deprecated and prefers the v1 download endpoint shown above.